**Why per-product call counts don't match a connector's 30-day total**

A connector author who adds up the calls from claude.ai, Claude Desktop, Claude Code, and Cowork at claude.ai/directory/manage will get a number that differs from the 30-day Tool calls total. The mismatch is expected. Those rows span only 7 days, any product under 50 calls is omitted, only a fixed set of Claude surfaces appears, and Anthropic's internal monitoring traffic is filtered out. The rows belong to the Usage by product table, part of the beta metrics for published remote MCP servers in the Claude connector directory.